The transcripts role in the Enterprise Frontier Safeguards (EFS) template for a customer-held Amazon S3 bucket on Claude Platform accepts three source identities, the labels set on an AWS STS session when the role is assumed. `anthropic-efs-transcripts` writes objects under `transcripts/`. `anthropic-efs-transcripts-removal` lists versions with `s3:ListBucketVersions` and permanently deletes them with `s3:DeleteObjectVersion` under that prefix. `anthropic-efs-transcripts-check` writes, lists and deletes the setup check's probe objects, and only under `transcripts/test-setup/`.